A typed-in stock price in a valuation spreadsheet might carry the comment "Source: Market data script 2025-10-12 Close price", while historical revenue might carry "Source: 10-K FY2024 Page 32 Consolidated Statements". Both follow the template "Source: [System/Document], [Date], [Reference], [URL if applicable]", which records where a number came from. Shares outstanding, beta and consensus estimates get the same treatment. Attaching such a comment to every hardcoded value is a requirement of the dcf-model skill, the discounted cash flow model builder in Anthropic's anthropics/financial-services repository.